Grant writer Elijah watches an agent draft a proposal, get it graded, and rewrite it. The progress panel his colleague built says "Review 0" on the first pass, and they disagree about whether that number is a bug.

It is the real value. In the Claude API's Managed Agents beta, an outcome is something the agent should produce, and it is checked in evaluation cycles. When a cycle begins, the session emits `span.outcome_evaluation_start`, which `GET /v1/sessions/{session_id}/events` can return. The event carries `outcome_id`, the `outc_` ID of the outcome being evaluated, and `iteration`, a 0-indexed revision cycle number.

An `iteration` of 0 is the first evaluation, 1 is the re-evaluation after the first revision, and so on. To show Elijah a natural count, the panel can display `iteration + 1`, and it can use `outcome_id` to tell which outcome the review concerns.